**Plugins API read endpoints open to a Compliance Access Key**

The read endpoints of the Plugins API, part of Anthropic's Admin API, accept a Compliance Access Key with `read:compliance_org_data` while the Compliance API is on. For a Claude Enterprise organization, such a key can:

- List plugins and retrieve a plugin
- List a plugin's versions, retrieve a version, and download a version's files
- List a plugin's installation settings and its shares
- List plugin marketplaces and retrieve a marketplace